**`tool_use_result` on `SDKUserMessage` (TypeScript Agent SDK)**

`tool_use_result` is an optional field of `SDKUserMessage` in the TypeScript Agent SDK. On a user message that carries a `tool_result` block, it holds the tool's structured output object, not the text that was sent to the model. Its declared type is `unknown`, because the shape varies with the tool named by the matching `tool_use` block. For the `Agent` tool, for instance, the value is an `AgentOutput`.

```typescript
tool_use_result?: unknown;
```